8 MiB is the largest MCP response that gets accepted when you host Claude Managed Agents yourself. MCP, the Model Context Protocol, is how outside systems supply tools to an agent. If a tool on such a system returns 10 MiB of data, for example, the reply is over the limit, and the component that rejects it is your self-hosted Claude Managed Agents server.